Keeping the tail of a conversation during compaction, or summarizing in the background and swapping the result in, normally counts as a recurring break of preserved thinking on Claude models like Claude Fable 5.2: the client has rewritten history that `thinking` blocks depend on. A developer who wants either pattern in append-only form, meaning with no edit to what was already sent, can get it through on-demand compaction. That feature is in beta on the Claude API under the name `compact-2026-09-04`.